**Built it, but can't give it to the whole company**

Kwame, a design lead at a logistics firm, spent an afternoon capturing the company's typography, colors, and components for Claude Design. Now he wants every colleague to use his work, and he wants it to be the standard choice for new designs.

What Kwame made is a design system, and the permissions around it are split. In Claude Design on Team and Enterprise plans, anyone with access to design systems can create one, which is why he could build it himself. Only an Owner or Primary Owner can share a design system with everyone in the organization or set the default design system.

Unless Kwame holds one of those roles, his next step is to ask an Owner or Primary Owner to share it organization-wide and set it as the default.